**I heard that a Voyage AI key from MongoDB Atlas forces me to hand-write HTTP calls in our TypeScript backend. True?**

That's mistaken. Voyage AI has an official TypeScript client, and it works with a model API key created in MongoDB Atlas. The step to remember is setting the client's `environment` option to this value:

```text
https://ai.mongodb.com/v1
```

The URL uses `ai.mongodb.com`, the host that Atlas model API keys work with. Keys scoped to a geography are the exception, as they use that geography's endpoint. Raw HTTP requests to the Atlas Embedding and Reranking API remain available if you prefer them, but an Atlas key doesn't require that approach. MongoDB describes the client setup under [TypeScript client](https://www.mongodb.com/docs/voyageai/api-and-clients/#typescript-client).